A recipe app converts long blog posts into ingredient lists and steps. Most imports work, but occasionally the JSON decoder throws an error on text that ends partway through a step. The developer is puzzled, because the request already sends a schema.

Structured outputs on the Claude API make Claude's response follow the schema given in `output_config.format`, yet a response can still end early. Two causes are a refusal, where Claude declines the request, and the token limit. A very long recipe under a small `max_tokens` value could hit the second.

The fix is to change the order of operations. The response carries a stop reason that says why Claude stopped, and the app should check it before parsing the JSON. If the response ended early, the app handles that case separately. For a streamed request, the stop reason to check is in the `message_delta` event.